Giving MCP tools to the cloud threads of a Claude project takes a single connection on your claude.ai account. An MCP server installed only on your computer, or listed in a repository's `.mcp.json`, doesn't load in these threads, which run as cloud sessions. What they use instead are the account's connectors, the MCP servers you set up at claude.ai/customize/connectors. The Projects feature is a public beta available on Pro, Max, Ultra, Team, and Enterprise.